**Q: My scheduled task lives in a project. Does every run begin fresh in auto mode like my other ones?**

Not necessarily. In a project, a run of a Claude Code cloud scheduled task (formerly a routine, in research preview) can continue an existing thread rather than start a new session. A run like that keeps whatever permission mode the thread is in at the time.

Starting in auto mode, where a classifier model allows or blocks actions that would otherwise wait for approval, applies when a run starts a new session on Anthropic's cloud and auto mode is available. If a project run prompts more or less than you expected, look at the permission mode its thread was in when the run began.